Each morning a ski resort's service asks Claude to write the snow report, and the on-call engineer watches those outgoing calls through Sentry's `httpx` integration. The calls disappeared from monitoring on the day the service adopted the `anthropic` Python SDK 1.x, although reports are still published.

SDK 1.x sends requests through `httpx2`, a fork of `httpx`, while the integration patches `httpx` itself. Aliasing one module to the other lets tracing and APM tools, OpenTelemetry's `HTTPXClientInstrumentor` included, see Claude requests again:

```python
# the very first lines of the application's entry point
import httpx2

httpx2.alias_httpx()

# monitoring imports and setup come after this point
```

Order is what makes it work. `httpx2.alias_httpx()` must precede the import of the instrumentation library and of `httpx`; if `httpx` or `httpcore` is already loaded, it raises `RuntimeError`. The call belongs in applications, never on a library's import path.